**Chunk size and call sequence in Python meta-summarization**

*20,000 tokens per chunk, right? And how many Claude API calls?*

The default is 20,000 characters, not tokens. Meta-summarization (summarize chunks, then combine) makes one call per chunk through `summarize_document()` plus one final `client.messages.create` call. A condensed version with shortened prompts, defaulting to Claude Opus 5.6:

```python
import anthropic

client = anthropic.Anthropic()


def chunk_text(text, chunk_size=20000):
    return [text[i : i + chunk_size] for i in range(0, len(text), chunk_size)]


def summarize_document(
    text, details_to_extract, model="claude-opus-5-6", max_tokens=16000
):
    details = "\n".join(details_to_extract)
    prompt = f"Summarize this agreement. Focus on:\n{details}\n\n{text}"
    response = client.messages.create(
        model=model,
        max_tokens=max_tokens,
        messages=[{"role": "user", "content": prompt}],
    )
    return next(block.text for block in response.content if block.type == "text")


def summarize_long_document(
    text, details_to_extract, model="claude-opus-5-6", max_tokens=16000
):
    details = "\n".join(details_to_extract)
    chunk_summaries = [
        summarize_document(
            chunk, details_to_extract, model=model, max_tokens=max_tokens
        )
        for chunk in chunk_text(text)
    ]
    prompt = f"""Combine these summaries into a coherent overall summary:
<chunked_summaries>
{"".join(chunk_summaries)}
</chunked_summaries>
Focus on:
{details}"""
    response = client.messages.create(
        model=model,
        max_tokens=max_tokens,
        system="You are a legal expert that summarizes notes on one document.",
        messages=[{"role": "user", "content": prompt}],
    )
    return next(block.text for block in response.content if block.type == "text")
```

A 60,000-character text yields three chunks and therefore four calls.